Whether a study has been supported, disputed, or contextualized by other researchers is something that citations can show. Scite claims to supply citations of this kind. Its listing in the Claude marketplace states that "Each response is backed by real scientific sources," and that the accompanying citations show those three ways in which other researchers have responded to the studies.